**Access-control decisions do not rest on a static manifest**

A Model Context Protocol (MCP) client validates a server's tools, resources and prompts, together called primitives, at runtime by calling `tools/list`, `resources/list` and `prompts/list`. It has no way to base a safety or access-control decision on definitions in the server's static discovery document, because those definitions are intentionally absent from it. That document is the MCP Server Card, and SEP-2127, the Final historical proposal created on 2026-01-21, names this design primitive exclusion and counts it as a safety property.